**Q: I've been writing polished guides on my Claude Code wins and DMing the same answers over and over. I figured thoroughness was the job, but I'm burning out. What am I doing wrong?**

You're doing more than the role asks. The Claude Code champion kit in the Claude Help Center keeps championing sustainable with three lighter practices:

- **Wins and prompts:** capture them in the moment with a screenshot and one or two sentences. Avoid turning them into formal write-ups.
- **Questions:** answer once, publicly, in a shared channel. When the same question comes up again, link back to that answer.
- **Weekly show-and-tell thread:** your part is only the opening prompt. The team supplies the content.

Done this way, posting takes about 15 minutes a week, answering about 20, and hosting the thread about 5.